OAuth tokens are the one part of a Claude Enterprise member sign-out that is limited to the calling organization. The beta Admin API request `POST /v1/organizations/users/{user_id}/sign_out` ends the tokens issued for that organization, whichever app holds them, such as Claude Code or a third-party app. Those apps must sign in again. A token almost always stops working at once, and within an hour at most. Tokens issued to the person's account rather than to an organization keep working, and the request can't end them.